The internal prototype that became Claude Design carried Anthropic's brand in its prompts. Nate Parrott, the Anthropic product designer who built it, spent a while distilling the essence of that brand, meaning the fonts, colors, assets and principles Anthropic's products use, into prompts. As a result, when he typed a request into the tool, the output complied with the Anthropic brand guide. His reasoning was that product design is driven by applying knowledge of the product and brand one works on.